# Choosing how a Claude Code self-hosted runner gets its git identity

Operators of Claude Code self-hosted environments (public beta, Team and Enterprise plans) control the runner image, and every commit needs a git identity. There are two ways to supply one.

**Pick `--configure-git` when commits should match Anthropic-hosted sessions.** With this flag, or with `SELF_HOSTED_RUNNER_CONFIGURE_GIT=1`, the runner writes global git config as it starts, including `user.name = Claude` and `user.email = noreply@anthropic.com`.

**Ship the config in the image when you want control, such as your own bot identity.** Set it system-wide so that it holds for whichever user the runner process runs as:

```dockerfile
RUN git config --system user.name "Claude" && \
    git config --system user.email "noreply@anthropic.com"
```

Substitute your bot's name and email if you prefer, because the runner doesn't override these values. With no identity at all, `git commit` fails with `Please tell me who you are` and sessions stall.

Two matters don't depend on the choice.

First, push access remains your job, since `--configure-git` sets up no push credentials. Avoid baking a long-lived or broadly scoped credential into a shared image, where every session the image runs can use it, regardless of who started that session. Have your wrapper script, which mints per-session credentials, trade the session JWT with your own token service for a short-lived, least-scoped token based on the session's creator. Combine that with an ephemeral per-session container, which requires `--capacity 1`. Behind a self-hosted Agent Proxy, the exchange needs a runner that registers directly.

Second, Claude Code instructs Claude to end commit messages with a `Claude-Session: <url>` trailer under either approach. Setting `attribution.sessionUrl` to `false` in the runner host's `~/.claude/settings.json` and restarting the runner removes that instruction.